After a team upgraded Claude Code, its observability administrator noticed that the log pipeline held much more text than before. She had set things up to record what developers typed, and now the replies were appearing too.

The cause was the `claude_code.assistant_response` OpenTelemetry log event, added in Claude Code 2.1.193 (June 25, 2026), which contains the model's response text. The text is redacted unless `OTEL_LOG_ASSISTANT_RESPONSES=1`, with one exception: when that variable is unset, it follows `OTEL_LOG_USER_PROMPTS`. Deployments already logging prompt content therefore began receiving response content on upgrade.

To return to logging prompts only, she sets the variable explicitly:

```bash
OTEL_LOG_ASSISTANT_RESPONSES=0
```

An administrator who does want the response text, whether or not prompts are logged, sets `OTEL_LOG_ASSISTANT_RESPONSES=1` instead.